**`process_tool_calls`: one result per computer call (Python)**

`process_tool_calls` is an example function for Claude Platform's `computer_toolset_20260801` that returns a `tool_result` for every computer `tool_use` block. Successful, failed and skipped actions are all answered, and `failed` decides when execution stops. `handle_computer_action` is your function that runs one action.

```python
NOT_EXECUTED = "Not executed: an earlier computer action in this turn failed."


def process_tool_calls(response: Message) -> list[ToolResultBlockParam]:
    tool_results: list[ToolResultBlockParam] = []
    failed = False
    for block in response.content:
        if block.type != "tool_use" or block.toolset_name != "computer":
            continue
        result: ToolResultBlockParam = {
            "type": "tool_result",
            "tool_use_id": block.id,
            "toolset_name": "computer",
        }
        if failed:
            result["content"] = NOT_EXECUTED
            result["is_error"] = True
        else:
            try:
                result["content"] = handle_computer_action(block.name, block.input)
            except Exception as err:
                result["content"] = f"Error: {err}"
                result["is_error"] = True
                failed = True
        tool_results.append(result)
    return tool_results
```